**Q: I'm months behind on my bookkeeping, honestly. Can Claude help me get caught up if my books are in QuickBooks?**

Yes, through the Intuit QuickBooks plugin for Claude, announced in the Claude changelog on December 7, 2026 and available in the US. Catching up on your books is the job the changelog highlights for it, and it names three tasks. The plugin lets you categorize transactions, match those transactions with invoices and bills, and reconcile your accounts with your bank statements. You need to add the plugin from Plugins in Claude and connect your Intuit account first.